Someone opening the Claude Console leaves a trace in Cloud Audit Logs for Claude Models on Google Cloud (Anthropic managed), though later actions in that visit may not show up. The same always-on log type records calls to the encryption key routes, plus certain organization-level routes that are absent from the IAM permissions page. Look for all of these in the Admin Activity logs.